A veteran Linux administrator, Pavel thinks in crontab lines. When he asks Claude Code to run something on a timetable, he wants to know what actually happens underneath and how to be precise about it.

Claude Code uses three tools for session-scoped scheduled tasks, and he can reference them by name:

- `CronCreate` schedules a new task. It accepts a 5-field cron expression, the prompt to run, and whether the task recurs or fires once.
- `CronList` lists scheduled tasks with their IDs, schedules, next run times and prompts. Next run times in those rows require Claude Code v2.1.299 or later.
- `CronDelete` cancels a task by ID.

Pavel can therefore ask Claude to use `CronCreate` with `0 9 * * *` and a recurring prompt, then confirm the result with `CronList`.